A research lab's script reviewer crashes at startup because its saved-results file holds broken JSON. On another day, a read-only folder makes it throw away an answer that had just been computed.

Claude's Python orchestration-mode example treats its journal, the local JSON file of finished subagent results, as something that may fail. On reading, an unreadable or corrupt file raises `OSError` or `json.JSONDecodeError`, and the loader returns an empty dict:

```python
def _load_journal() -> dict:
    try:
        with open(JOURNAL_PATH) as file:
            return json.load(file) or {}
    except (OSError, json.JSONDecodeError):
        return {}
```

On writing, the save sits in a `try` block whose handler only logs, and the result is returned afterward:

```python
except OSError as error:
    print(f"[journal] write failed: {error}", file=sys.stderr)
```

A bad journal therefore leads to recomputation, and a failed save leaves the current run's computed result intact.